**Q: Can my Claude Code SessionStart hook script skip `npm install` in cloud sessions when nothing changed?**

Yes. In `scripts/install_pkgs.sh`, save file hashes after each successful install and compare them on the next run:

```bash
cd "$CLAUDE_PROJECT_DIR" || exit 1
hashes=node_modules/.install_pkgs.sha256

if ! sha256sum --check --status "$hashes" 2>/dev/null; then
  rm -f "$hashes"
  if npm install; then
    sha256sum scripts/install_pkgs.sh package.json package-lock.json > "$hashes" || rm -f "$hashes"
  fi
fi
```

Removing the old hashes first makes a failed install run again next time. To verify, ask Claude in a cloud session to show `node_modules/.install_pkgs.sha256`. If it's missing, ask Claude to run `npm install` and report the error.

Add any other files `npm install` reads, such as a workspace's `package.json`, an `.npmrc`, or `postinstall` script inputs, to the `sha256sum` command that saves the hashes. Otherwise, old packages remain after those files change.